Planning, drafting, scheduling and publishing social posts across 14 networks, all from a chat, is the job that one Claude marketplace plugin claims in its listing. That plugin is Antwork, a social-media toolkit. Its marketplace page is found at claude.com/marketplace/plugins/antwork, where an "Add to Claude" link appears beside the description.